A craft brewery's developer has set up an agent to summarize fermentation-tank logs every Monday at 6:00. It is Wednesday, and she wants to see real output before the brewers start depending on it.

The job is a scheduled deployment in Claude Managed Agents: an agent on a cron schedule, where each firing creates a session. She doesn't need to wait five days, because a deployment can be run manually. In the Python SDK:

```python
client.beta.deployments.run(deployment.id)
```

Over raw HTTP, the call is `POST /v1/deployments/{deployment_id}/run`. Either form creates a session immediately, which makes a manual run the way to test a deployment before committing to its schedule. Deployments are in beta and require the `managed-agents-2026-04-01` header, which the SDK sets automatically for `client.beta.deployments.*` calls.